A venture investor is puzzled that a company with few engineers can cover millions of financial documents and still release features quickly. For Kepler, Anthropic's April 30, 2026 article credits the architecture. Separating Claude's reasoning from Kepler's deterministic infrastructure lets a small team build at this scale. Claude handles the interpretation layer, which would otherwise require many domain-specific NLP (natural language processing) engineers, and Kepler's infrastructure handles the rest. Speed comes from modularity: the team can improve the reasoning at one stage without touching the rest of the pipeline. As a result, the article says, new capabilities that would take a large team months to ship can be built in weeks.